**Who reopens the stream when the connection drops?**

A prototype that reads a Claude Managed Agents (beta) event stream and answers custom tool calls in a plain loop does nothing about a dropped connection or a process restart. Before production, someone has to take on that job. One option is to write the reconnection logic yourself. The other, for teams working in Go, TypeScript, or Python, is to let the SDK reconnect by adopting its tool runners.